An architect is planning a large catalog of Model Context Protocol (MCP) tools. Some names will be written by hand, others produced by a code generator, and she wants them grouped by department. She worries that any naming standard will be too strict for that mix.

SEP-986, the MCP proposal on tool name format created on 2025-07-16, set out four goals that match her concerns. Names should be predictable and interoperable across clients. Hierarchical and namespaced names should be possible, for example with `/` and `.`, as in `user-profile/update` or `admin.tools.list`. Both human-readable and machine-generated names should be supported. Unnecessary restrictions that could block valid use cases should be avoided.

Because SEP-986 is a Final, historical record that omits later protocol changes, she should confirm the details in the current MCP specification and its changelog before configuring the generator.